In the `supplier-quote-request` skill of Claude for Manufacturing, the HELD label, which marks a draft as not yet ready, is for supplier emails only. The RFQ package never takes it and always stays `=== SUPPLIER RFQ PACKAGE — SENDABLE ===`. The reasons are that the buyer releases the package at its own gate and that any items missing from it are listed outside the package block.